A program coordinator at an animal rescue has just found a new set of tools for charities in Claude, and he is tempted to jump straight to a grant proposal. He asks a colleague whether anything should come first. With the Claude for Nonprofits plugin, something should: the recommended starting point is to ask Claude to map where the organization keeps its information. The reason is that the plugin is a set of skills and connectors, and its other skills build on that map. Those skills cover fundraising, from finding funders through proposals and reports, along with marketing, hiring, and board support. The coordinator's order of work is therefore to request the map of the rescue's information first and to turn to the grant proposal after that.